**Sending PDF bytes inside the request**

Suppose a PDF sits on your machine or has no URL, and you want it to travel in the Messages API call to Claude. Encode it as base64 and put the string in the user message, ahead of your question. The shape that does this is a `document` block with a `base64` source, shown with the Anthropic Python SDK (`pdf_data` is the encoded PDF):

```python
client = anthropic.Anthropic()
message = client.messages.create(
    model="claude-opus-5-6",
    max_tokens=1024,
    messages=[{
        "role": "user",
        "content": [
            {
                "type": "document",
                "source": {
                    "type": "base64",
                    "media_type": "application/pdf",
                    "data": pdf_data,
                },
            },
            {"type": "text", "text": "What are the key findings in this document?"},
        ],
    }],
)
```